Option B in the respond mode of the takedown skill, from Anthropic's claude-for-legal ip-legal plugin, is sending a §512(g)(3) counter-notice to a DMCA takedown. It fits when the recipient has a good-faith belief the material was misidentified or removed by mistake, often because the use is licensed, is fair use, or the sender doesn't own the work. The counter-notice is sworn under penalty of perjury and consents to federal court jurisdiction. It leaves the decision with the sender for 10–14 business days: a lawsuit keeps the content down, and otherwise it is restored. The next step is:

```
/ip-legal:takedown --counter
```